Each time Kenji edits his SQL-generation prompt, he retypes a dozen questions by hand and notes the outcomes in a spreadsheet. He wants a repeatable test run for his Claude-based tool. The Claude Cookbook guide "Text to SQL with Claude" (September 23, 2024) builds its evaluation framework with Promptfoo, an open source LLM evaluation toolkit, and it fits his need.

The guide's evaluation is configured in `evaluation/promptfooconfig.yaml`, which is where the Haiku model and the Sonnet model under test are set. Two commands do the work. The first runs the evaluation, and the second renders its results:

```bash
promptfoo eval
promptfoo view
```

Kenji can run `promptfoo eval` after a prompt change and then inspect the outcome with `promptfoo view`. The pass rates and costs printed in the guide come from an older recorded run, so his own run is what gives him numbers for current models.